An agent with tools attached can reach its token trigger and still get nothing to replace its history with. The API asks the model to summarize the conversation, and now and then the model responds by calling one of the request's `tools` instead. It happens only occasionally, but on Claude Platform it is a listed limitation of threshold compaction, the beta feature that summarizes older context automatically. The visible sign is a response whose `compaction` block carries `content: null`.